Before a Python agent built on Anthropic's browser toolset (beta) may run scripts and upload files, several pieces must be in place: a driver implementing both actions, an approval callable, a file policy for the uploads, and egress rules limiting the browser to the task's hosts. The first three meet in the driver's constructor, where `make_confirm()` and `url_policy` are functions you write and `configs` enables `javascript_exec` and `file_upload`:

```python
from anthropic.tools.browser import BetaLocalFilePolicy

browser = MyBrowser(
    backend,
    configs={"javascript_exec": {"enabled": True}, "file_upload": {"enabled": True}},
    confirm=make_confirm(),
    url_policy=url_policy,
    file_policy=BetaLocalFilePolicy(
        upload_roots=["/task/uploads"],
        download_dir="/task/downloads",
        expose_download_paths=False,
    ),
)
```